**My system prompt tells the agent to `cd` into the project, but I never set a path when mounting. What directory should I name? I'm using Claude Managed Agents.**

If you leave out `mount_path`, a `github_repository` resource is cloned to `/workspace/<repo-name>`. A repository at `https://github.com/acme/storefront` lands in `/workspace/storefront`.

To choose the location yourself, set `mount_path` to a directory under `/workspace`:

```python
{
    "type": "github_repository",
    "url": "https://github.com/acme/storefront",
    "mount_path": "/workspace/app",
}
```

That example is Python. Java and PHP call the field `mountPath`, and C# and Go call it `MountPath`. The field is optional, and it belongs to session resources in the Claude Managed Agents beta (header `managed-agents-2026-04-01`).